Ask first, listen second: that order felt natural to the developer of a crossword generator whose agent checks candidate words against the app's own dictionary. For a basic streaming client in Claude Managed Agents, the order is the reverse. The Python code opens `client.beta.sessions.events.stream(session.id)` and only then sends the `user.message` that starts the turn, so the stream is already live when the work begins.

```python
with client.beta.sessions.events.stream(session.id) as stream:
    client.beta.sessions.events.send(
        session_id=session.id,
        events=[{
            "type": "user.message",
            "content": [{"type": "text", "text": "Build a puzzle about rivers."}],
        }],
    )
    for event in stream:
        ...  # handle agent.custom_tool_use and the other events
```

The dictionary checks arrive as `agent.custom_tool_use` events, which are requests for a tool the client runs. Opening early doesn't make the connection permanent: a stream can fail or end before the turn is over, so reconnect until the status that ends the turn appears.